A null model, pricing tier, region or speed in Claude Enterprise per-user usage rows is expected whenever that dimension was left out of `group_by[]`. After grouping, some nulls remain. Code execution or some flat fees may have no specific `model`, code execution has no `context_window` tier, and an unset region leaves `inference_geo` empty (the filter `inference_geos[]=not_available` selects those rows). When populated, the tier reads `0-200k` or `200k-1M`, the region `global` or `us`, and `speed` reads `fast` or `standard`. This behavior belongs to the legacy `GET /v1/organizations/analytics/user_usage_report` endpoint, which needs a `read:analytics` key.